**Errors from List Bundle Credentials**

List Bundle Credentials, the beta Claude API endpoint for listing a Claude Tag Bundle's credentials, has four specific error codes, and all four come with HTTP status 403:

- `api_key_scope_missing`
- `claude_tag_writes_not_enabled`
- `compliance_configuration_restricted`
- `organization_level_scoped_api_key_required`

These are not the only possible failures. Like any method of the Claude API, this endpoint can also return the general HTTP errors.